**I set `model` in my project's local settings, which should beat my other files, but Claude Code still starts on a different model. What else could be in play?**

Look at your shell environment and launch command. Some Claude Code settings keys have an environment variable or command line flag that overrides the settings value no matter which file set it. For the `model` key, an exported `ANTHROPIC_MODEL` variable overrides the setting, and the `--model` flag overrides both for a session.

Unset the variable or drop the flag to get your file's value back. These overrides are decided key by key, so whether that fix works for another setting depends on the key; check that key's entry in the settings reference and the variable's row in the environment variables reference.